Michael Carpenter of Twilio recounted a debugging episode from his work with Claude Code on the Feature Factory. A Twilio function was throwing errors because a response body was passed as an object instead of a string, which crashes the serverless runtime. He fixed it, but the alerts kept firing, since a second, unrelated bug produced the same error code. Once both root causes were understood, Claude searched the entire codebase and found 29 more latent instances of the same pattern across different files, in seconds, with a single regex.